Suppose a chat interface streams from Claude Opus 5.6, prints a "[Thinking...]" label when a thinking block starts, and then shows no reasoning text until that block ends. That gap is expected on Claude Opus 5.6 and on Claude Sonnet 5.6, since the Claude API sends the summary for a thinking block only at the point where the block finishes. The timing applies to summarized thinking, requested with `display: "summarized"` in the `thinking` parameter.